A procurement manager comparing vendors for an enterprise deployment wants to test the Claude API before recommending it. There is no trial that the manager can switch on independently, because Anthropic provides no self-serve trial of the API. Since the evaluation is for enterprise use, the right move is to bring up a trial with the sales team, using the contact page at claude.com/contact-sales.